Removing a project in Claude's new projects experience removed more than the project itself. Its remote sessions went with it, which could affect any chat still continuing in one of them, so anything worth keeping had to be exported beforehand. This deletion, and the deletion of those projects' files, became possible through the Compliance API on December 11, 2026.